A large job such as closing the month can be handed to Claude as a single request, with the user still deciding at each stage. The Small Business plugin makes this possible because some of its skills (instruction sets for specific tasks) run several others in order and ask the user for a decision between steps. `/close-month` works this way, running `month-end-prep`, `cash-flow-snapshot` and `report-builder`. So do `/pay-the-bills` and `/plan-payroll`.